**Q: We configured Claude Desktop through Setup, then deployed a tiny device profile with only `autoModeRules` on v6.28899.2. Now WSL is blocked and shell commands have no network. What happened?**

In Claude Desktop v6.28899.2 (2026-11-19), a device profile containing `autoModeRules` or the Beta key `sshHostSandboxUnavailable` replaced the settings made in Setup. The profile therefore had to hold everything the device needs, such as its connection to your provider.

Two further effects match your symptoms. As with any device profile, a computer's first one blocked WSL sessions until `disableWslSessions` was set to `false` machine-wide. Where settings had been made in Setup, the profile also cut off network access for Code's shell commands on macOS and Linux until `coworkEgressAllowedHosts` was set in the profile.